**Q: I've been saving things in Evernote for ages and keep seeing "Evernote MCP server" mentioned alongside Claude. What does that thing actually do with all my old material?**

According to the Evernote plugin's listing in the Claude marketplace, the Evernote MCP server is the piece that connects your Evernote account to your AI tools, so those tools can work from the notes, documents and files you have already collected. The listing describes three broad kinds of work. The server can search across years of captured material, it can edit and organize what is already there, and it can file new work straight back into your notebooks. That means your existing collection serves as the material to draw on and also as the place where new work ends up.